**Q: When is it worth going all the way to the `max_tokens` ceiling for agentic work on the Claude API? And what is the ceiling?**

The maximum is 128,000. Use it when a single cut-off attempt would be costly; otherwise 64,000 is the recommended value for agentic work. `max_tokens` limits the length of one response, and two habits go with values this large. First, stream the response. Second, check why the response ended, and handle `stop_reason: max_tokens` as a failure instead of accepting the truncated output as finished work. A high cap adds no charge in itself, because billing covers the tokens generated. If you need to spend less, adjust effort, which the model can see.